Kwame builds internal dashboards, and his Claude Code requests to Microsoft Foundry travel through an LLM gateway, a proxy his organization operates. He put his credential in `ANTHROPIC_FOUNDRY_API_KEY` and was refused. The gateway team explained that their proxy reads only bearer tokens.

The cause is the header: Claude Code sends `ANTHROPIC_FOUNDRY_API_KEY` as `x-api-key`. For a gateway that expects a bearer token, the variable to use is `ANTHROPIC_FOUNDRY_AUTH_TOKEN`, whose value goes out as the `Authorization: Bearer` header.

```bash
export ANTHROPIC_FOUNDRY_BASE_URL=https://llm-gateway.example.com/foundry
export ANTHROPIC_FOUNDRY_AUTH_TOKEN=your-gateway-token
export CLAUDE_CODE_USE_FOUNDRY=1
```

If Kwame's old API key line is still in his shell, the token wins, because `ANTHROPIC_FOUNDRY_AUTH_TOKEN` takes precedence over `ANTHROPIC_FOUNDRY_API_KEY` when both are set. The same rule matters in reverse: someone whose gateway reads `x-api-key` should not leave a stale auth token set.